Anyone on a paid Claude plan with a macOS or Windows computer gained general access to two desktop products on April 9, 2026. The route to them is the Claude desktop app, available from claude.com/download. The two products were Claude Code on Desktop and Claude Cowork, and Anthropic announced their general availability in a post titled "Making Claude Cowork ready for enterprise".